`com.anthropic.sdk.csharp*` is the pattern that selects the Anthropic C# SDK's sources for OpenTelemetry tracing. An application passes it to `AddSource` when it sets up its OpenTelemetry tracer provider. Once the sources are added, every request that the SDK sends to the Claude API produces a span. The trailing asterisk is part of the string and should be written exactly as shown.

```csharp
AddSource("com.anthropic.sdk.csharp*")
```